Two requests land on the same afternoon at a company that makes point-of-sale software for bakeries. One asks for a single new repository to be opened to Claude in Slack. The other asks that Claude's GitHub access follow a file in version control, applied automatically whenever teams are reorganized.

Both concern a Claude Tag Bundle, which gives Claude access to GitHub repositories wherever it is attached in Slack, but they suit different routes. The single addition is a one-time change, and editing the Bundle in claude.ai handles it.

The second request fits the Bundle repositories endpoints of the Claude Tag API, a beta limited to Claude Enterprise organizations. Use them to keep a version-controlled list of the repositories that Claude can use from Slack, to grant or remove a team's repositories from a pipeline, or to let Claude read a repository without writing to it.